A technical lead planning a webinar dashboard wants a number for how long a customer's Zoom connection lasts before the customer must approve it again, so that she can hard-code a timer. The zoom-oauth skill in the partner-built Zoom plugin (anthropics/knowledge-work-plugins) does not offer a fixed one. It says that the lifetime of a refresh token, the credential used to get new access tokens, can vary, and that about 90 days is common for some user-based flows.

The skill advises treating the lifetime as configuration or behavior that can change. Its recommendation is to rely on runtime errors plus a re-authorization fallback. For the dashboard, that means reacting to the error when a refresh fails. If the refresh token has expired, the app redirects the customer to the authorization URL to restart the flow.